In "Zero Trust for AI Agents", Anthropic predicts which organizations will be best positioned for the shift to AI agents. They will not necessarily be the ones with the most advanced AI. The guide names two traits instead: fundamentals strong enough that AI-assisted scanning finds fewer bugs in the first place, and agent deployments that were architected for breach from day one.